An air-quality dashboard lets Claude Opus 5.6 query sensor stations through tools on the Messages API. The developer wrote a Python filter that keeps only the tool calls from each response before sending the readings back, since the other entries look like blank filler.

Those entries are thinking blocks, which carry Claude's reasoning. One can have no readable text, because the text is hidden by default, and still hold a signature, an encrypted copy of the full thinking. When the app returns tool results, the thinking blocks are required, so the filter has to go. The app adds the whole response to the history before it adds the tool results:

```python
messages.append({"role": "assistant", "content": response.content})
```

Here `response` is what `client.messages.create` returned. Thinking blocks always go back unchanged, and that includes the empty ones.